**Q: I assumed nothing from Anthropic's commercial products could ever be used for training. So the thumbs-down button is just a rating, right?**

That assumption misses an exception. On commercial offerings such as Claude for Work (Team and Enterprise plans), the Console and the Anthropic API, materials that you explicitly report to Anthropic may be used to train its models, and the thumbs up/down feedback mechanisms are one way of reporting them. The same holds when you explicitly opt in to training by some other route.

Without an explicit step like that, Anthropic does not train on commercial chats or coding sessions unless you choose to participate in the Development Partner Program. Treat a thumbs up or thumbs down as a deliberate submission of the material to Anthropic.